**Which role carries tool calls and tool results in MCP sampling messages**

Tool calls travel in messages with `role: "assistant"` and tool results in messages with `role: "user"` under SEP-1577, the Model Context Protocol (MCP) proposal created 2025-09-30 and now preserved as a Final historical record. Text, image and audio blocks are valid for both roles. `ToolUseContent` is added only for `AssistantMessage`, and `ToolResultContent` only for `UserMessage`. In either message, `content` can be a lone block or an array of blocks. The union `UserMessage | AssistantMessage` is the new `SamplingMessage`, replacing this earlier shape:

```typescript
interface SamplingMessage {
  content: TextContent | ImageContent | AudioContent
  role: Role;
}
```